**Isn't `claude.ai` enough for Claude Desktop? Why open `api.anthropic.com`?**

*Asked by a network engineer:* I assumed the API host was only for developers, so I planned to leave it blocked for our Cowork (local mode) HIPAA rollout on Claude Enterprise.

Claude Desktop needs both, for different jobs. It uses `claude.ai` for sign-in, the Claude Desktop interface, and your organization's settings. It uses `api.anthropic.com` for Claude API requests, update checks, and the status that tells Claude Desktop the HIPAA configuration is on. That last item means the API host is directly tied to the HIPAA setup. Allow both through your proxy and firewall over HTTPS on port 443, along with `downloads.claude.ai`, the third host the setup depends on.